**Ran `claude --debug` to see what my hooks are doing and the terminal shows nothing extra. Where's the output?**

It is in a file. The `--debug` flag prints nothing to the terminal; Claude Code records hook execution details in the debug log file instead. After `claude --debug`, open `~/.claude/debug/<session-id>.txt`.

If you would rather choose the location yourself, start Claude Code this way:

```bash
claude --debug-file <path>
```

As an illustration, a `PostToolUse` hook on the `Write` tool that prints `hook-ran` leaves entries such as:

```text
2026-07-19T02:03:24.382Z [DEBUG] Hook output does not start with {, treating as plain text
2026-07-19T02:03:24.382Z [DEBUG] "Hook PostToolUse:Write (PostToolUse) success:\nhook-ran"
```